To send teammates a link to a Claude Code Remote Control session, meaning a local session you continue from another device, your organization must allow sharing first. The switch that allows it is the same one used for cloud sessions: **Share cloud sessions**, which an Owner turns on in **Organization settings > Data and privacy**. The word "cloud" in the label doesn't exempt Remote Control, so with that setting off, a Remote Control session can't be shared.